An interior-design app collects scanned floor plans, room photos, and long email threads with each client. Its product manager asks for two things in one request: a written renovation brief and a redrawn picture of the living room.

Claude Fable 5.2 covers the first. It accepts text and images as input, so the plans and photos can go in alongside the emails, within a context window of 1M tokens. Its output is text only, so the redrawn picture cannot come back from Claude Fable 5.2. The app can ask it to describe the new layout in words.

Length has its own ceiling. On the synchronous Messages API, one Claude Fable 5.2 response holds at most 128K output tokens, a separate figure from the 1M-token window.